One Google Cloud project carries every request for a tenant-communications tool used by property managers. Two managers have been accepted by Anthropic, and a developer proposes switching on the no-storage setting for that shared project.

On Claude Models on Google Cloud (Google managed), that proposal doesn't work. Zero data retention (ZDR) can cover a whole project, and the platform must keep ZDR off the project serving end customers whom Anthropic hasn't approved. The shared project serves exactly those customers. How to send the two approved managers' traffic is a question for the account team.

The setup also requires linked Google Cloud projects, and the platform can't unlink them itself, so it should be sure which projects to link beforehand. The account team should hear from the platform before it accepts the Platform Zero Data Retention terms. User profiles and enrollment links still come from a Claude API organization.